`shared` is where `lesson.json`, the common baseline file of Anthropic's `k12-lesson-plan-creation` skill, registers content that documents pull from. The listed kinds are a problem, a source, the exit ticket, vocabulary, look-fors and the context's numbers. For a revision, the skill has Claude make targeted edits to `lesson.json` first. Content registered in `shared` is edited there once, and every document that pulls it follows identically.